Moving a museum's exhibit-label translator from the Claude API to the museum's AWS account looked like a short job. The developer rewrote the calls to use the InvokeModel API on Amazon Bedrock and left the model setting untouched, still reading `claude-haiku-4-5-20251001`.

That setting has to change as well. InvokeModel belongs to Bedrock's `bedrock-runtime` endpoint, which also serves the Converse API, and this endpoint identifies Claude Haiku 4.5 by a Bedrock-style model ID. The string in the old setting is the Claude API's ID for the model.

```
Claude API:       claude-haiku-4-5-20251001
bedrock-runtime:  global.anthropic.claude-haiku-4-5-20251001-v1:0
```

Both strings name Claude Haiku 4.5 and share the date `20251001`. The `bedrock-runtime` form adds `global.anthropic.` at the front and `-v1:0` at the end, and the translator's InvokeModel requests need that full form.